**What a Claude Code self-hosted runner does not stop**

The runner in a Claude Code self-hosted environment, a public beta on Team and Enterprise plans, sends no signal to leftover processes when it stops a session. A leftover process here is one that keeps running after its shell command has exited, for example a service that daemonized. Such a process ends only when the container or VM is destroyed, which is one reason to run each runner process in a disposable container or VM.